Approval comes first, the ID on every request comes second, and test requests confirm the result. A developer starting from nothing has one earlier task, which is to set up the organization, using the Claude Console for the workspace step of that setup. This order of work describes the Claude Platform path that uses one user profile for a whole application under Enterprise Frontier Safeguards (EFS), open to those who answer No to the question about end users and hold the key and bucket.